Porting a shell script to Python surprised a developer at a podcast network. The `ant` CLI version, run with `--limit` set to 20, printed twenty members of the company's Claude Enterprise (claude.ai) organization. This version printed everyone:

```python
client = anthropic.Anthropic()

users = client.organization.users.list(limit=20)

for user in users:
    print(f"{user.id}: {user.email} ({user.role})")
```

Both tools behaved as designed. While code iterates over Admin API list results, the SDK fetches more pages automatically, so `limit` is the page size and not a cap on the total. To stop at twenty, the Python loop has to count and break.

The CLI flag means different things depending on the list. For member and invite lists, `--limit` sets the total number of results. For group and role lists, it sets the page size.